**Comment mode: which Claude artifacts have it**

Comment mode, where the next thing you choose gets a comment, belongs to Claude Slides decks and Claude Design designs. It doesn't apply to Claude Docs. In a doc, the comment button in the artifact panel's header shows or hides the list of all comments, and you add a comment with the doc's own comment shortcut. All three templates are offered on Free, Pro, Max, Ultra, Team, and Enterprise plans, and on Enterprise they turn on by default on October 15, 2026.